# Design note: recording where a Slack session ran and who started it

This note covers a report built on the Compliance API's List remote sessions endpoint (`GET /v1/compliance/apps/sessions/remote`). The report shows, for Claude Tag sessions started in Slack (`product_surface` of `claude_tag`), the Slack location and the person behind each session.

**Location.** The `slack` object describes the session's Slack conversation and can itself be null. Inside it, `workspace_id` is stored as given, in a nullable column. The value identifies either a workspace (`T0123ABCD`, for example) or, where the conversation is recorded under a Slack Enterprise Grid and not one of its workspaces, the Grid itself (`E0123ABCD`, for example). When neither is recorded, it is null.

**No classification by prefix.** A derived "is Grid" column based on the first letter was rejected. An identifier that begins with `E` may name a Grid, but some older workspace identifiers begin with `E` as well, so the letter proves nothing.

**Initiator.** For agent-owned sessions the report reads `started_by_user`, whose `id` and `email_address` describe the user who initiated the session, such as by mentioning Claude in Slack or via a scheduled trigger. The column is nullable for two reasons: an agent session may have no human initiator, and user-owned sessions leave the field null because the session's `user` started them.

**Key choice.** Rows are keyed on `started_by_user.id`, with the email address kept for display only. Once an initiator is no longer a member of an organization the API key may read, the object is still returned, but `email_address` becomes null. The `id` remains set, which preserves attribution.